**Does the helper need delegation settings too?**

No. In a Claude Managed Agents (beta) research pair, the agent that receives questions is set up like any other agent: on `claude-haiku-5-5`, with a name, description, system prompt and tools. Delegation settings belong to the agent that hands work out. The order follows from that: call the Python SDK's `client.beta.agents.create` for the worker, take `worker.id`, then call it again for the lead with `model="claude-opus-5-6"`. The second call is the only one given the `multiagent` argument, whose roster includes that ID:

```python
"predefined_agents": [worker.id, {"type": "self"}]
```